An incident write-up can identify a change by its commit hash or by its author. For the fictional e-commerce team in Anthropic's "Ship Your First Managed Agent" workshop, only the first is allowed: the writer puts something like "commit a1b2c3d" (an illustrative hash) and omits author names and emails. The team's word for this practice is blameless, meaning that the commit is named and the person never is. It is the first rule in `memory-seed/postmortem-conventions.md`, the workshop's postmortem conventions file in the GitHub repository anthropics/cwc-workshops.